At an architecture studio, several designers have both a personal login and a company login for the same online service. Lena, who administers the studio's software, would like the work connection in Claude to use only company sign-ins.

Enterprise-managed authorization for Claude gives her a setting for this. The feature, announced in beta on June 18, 2026, lets admins provision MCP connectors through the organization's identity provider (IdP), with Okta supported first. Lena can also require that a connector only ever connects through the IdP. According to Anthropic, this keeps personal accounts out of work tools, since the identity provider becomes the only route for that connector. The beta covers Team and Enterprise plans, and the studio needs to apply for access.